A training coordinator at a design agency asked the workspace Owner, Tomás, to collect the questions staff type into Cowork so she could build a better onboarding course. A month later she had enough, so Tomás switched the questions off, yet Claude's answers kept filling the collector.

This is how the **User prompts** checkbox behaves in Cowork monitoring, which exports OpenTelemetry events on Team and Enterprise plans. Found under **Content capture** in **Organization settings > Data and privacy**, **User prompts** adds user prompt text to events and matches the `userPrompts` category of the per-device `otlpContentCapture` key. Selecting it also selects **Claude's responses**. Once the selection is saved, clearing **User prompts** leaves **Claude's responses** selected, so Tomás has to clear that second checkbox himself and save if he wants the answers gone too. The checkboxes aren't available to every organization yet.